**Troubleshooting: Claude's request arrives without the expected Claude Tag credential**

*Applies to credentials added to a Bundle through the Claude Tag API (beta, Claude Enterprise organizations only).*

**Symptom:** The API stored the credential, but the service receives no secret from Claude's request, receives a different one, or grants unexpected access.

**Check the match.** Matching the host alone is not enough. The request must fit both `allowed_hosts` and `path_prefixes`, and it must be HTTPS on port 443. The HTTP method is not the cause, since any method is eligible.

**Check the kind of request.** Some requests aren't covered by domain entries, and credentials skip them although the API accepted the host. In an Anthropic-hosted environment, that includes calls to GitHub and anything sent by Claude's fetch tool.

**Look for an allow entry.** When an allow entry and a credential both match the same request, the request can lose its credential in some channels. Avoid adding an allow entry for traffic that a credential handles.

**Look for a competing credential.** If more than one matches, Claude Tag sends whichever comes first in the order of precedence. Between credentials at the same level, you have no way to pick.

**If the token arrives but its access is wrong:** with an `oauth2_jwt_bearer` credential, Claude Tag signs a JSON Web Token (JWT) and exchanges it for an access token. The `scope` setting is sent only as a claim in that JWT. When the service ignores the claim, the resulting token can allow more than requested, or less.